Before recommending a slide-building add-on to his sales team, an operations manager wants to know what actually happens between a request for a presentation and the finished file. He is wary of tools whose steps he cannot describe to colleagues.

For the Slideworks plugin, the Claude marketplace listing spells out three steps. First, for each slide, the plugin browses Slideworks' reference slides and core layouts. Second, it renders the deck on the Slideworks master. Third, it inserts the deck once. In the listing's words, it "browses its reference slides and core layouts for each slide, renders the deck on the Slideworks master, inserts it once." The manager can therefore tell his team that the browsing happens slide by slide, while rendering covers the whole deck and insertion happens a single time.